**Getting a fresh Sentry consent in the triage quickstart**

Re-running `./agents/setup.sh` alone will not trigger a new Sentry authorization, since the script checks the vault's credential list and bypasses OAuth on finding a match for the MCP URL. An archived credential drops off that list. So in the Sentry triage quickstart for Claude Managed Agents, the user takes the vault ID stored under `./vaults/sentry-triage.yaml` in `claude-lock.json`, lists and archives the old credential, reruns setup and gives approval in the browser.

```bash
ant beta:vaults:credentials list --vault-id <vault-id>
ant beta:vaults:credentials archive --vault-id <vault-id> --credential-id <credential-id>
./agents/setup.sh
```